**My `ant` member export came out short**

*I treated `--limit` as a batch size, since that's how it worked when I listed our Claude Enterprise groups with the `ant` CLI. My member list stopped at exactly the number I passed. Bug?*

That is the intended behavior. The meaning of `--limit` in the `ant` CLI depends on which Admin API resource you list:

- For member and invite lists, it is the total number of results you get.
- For group and role lists, it is the page size.

Your member export ended because it reached the total that you asked for, so pass a larger value. The SDK handles this differently: when you iterate over results there, it keeps fetching pages, and `limit` sets only the size of each page.